**Steps for running the Anthropic Terraform provider from a pipeline**

*What's the checklist for getting Terraform in our CI job authenticated to the Claude API?*

Use Workload Identity Federation, where the job authenticates with its own identity token. It takes four steps:

1. Set up federation by creating a service account, an issuer and a rule.
2. In the job, save the workload's identity token to a file.
3. Write a federation profile that names the rule, service account, organization and token file. Save it as `configs/<name>.json` in the configuration directory.
4. Set the environment variable `ANTHROPIC_PROFILE` to `<name>`.

A profile saved as `configs/ci.json`, for instance, is selected by setting `ANTHROPIC_PROFILE` to `ci`. Remove `ANTHROPIC_API_KEY` and `ANTHROPIC_AUTH_TOKEN` from the job, because either one wins over the profile unless the provider block sets `profile`.